`generateMeetingSummary` is the summarization function in the Zoom plugin's AI Integration guide, part of Anthropic's knowledge-work-plugins repository. It runs after the meeting ends and sends the full transcript to OpenAI's `gpt-4`, asking for key discussion points, decisions made, action items with owners and follow-up needed. A separate function, `extractActionItems`, requests a JSON array of `{task, owner, deadline}`.

```javascript
async function generateMeetingSummary(fullTranscript) {
  const response = await openai.chat.completions.create({
    model: 'gpt-4',
    messages: [{
      role: 'system',
      content: `Summarize this meeting transcript. Include:
        1. Key discussion points
        2. Decisions made
        3. Action items with owners
        4. Follow-up needed`
    }, {
      role: 'user',
      content: fullTranscript
    }]
  });
  
  return response.choices[0].message.content;
}
```